**How to prepare a setup for Android-MCP**

Android-MCP is an open-source tool that connects AI agents to Android devices by running as a lightweight MCP (Model Context Protocol) server. Its Claude marketplace listing sets three minimum requirements: a recent Python, ADB and UV. The steps below cover each one and then the listing's "Add to Claude" option.

**1. Check the Python version.** Android-MCP needs Python 3.13 or higher. An earlier release falls short of the stated minimum.

**2. Install ADB.** ADB stands for Android Debug Bridge. It is one of the two means that Android-MCP uses to interact with UI elements on a device, and the Android Accessibility API is the other. The listing calls this capability "Native Android Integration".

**3. Connect and authorize the device.** Having ADB installed is only part of this requirement. The listing also says to ensure that the Android device is connected and authorized.

**4. Install UV.** The server requires UV, which the listing describes as a fast Python package manager. The installation command it gives is:

```
curl -LsSf https://astral.sh/uv/install.sh | sh
```

Detailed installation instructions are in the UV documentation at https://github.com/astral-sh/uv.

**5. Add the server.** The Android-MCP page in the Claude marketplace, at https://claude.com/marketplace/plugins/android-mcp, has an "Add to Claude" option.